In a greenhouse-monitoring assistant, Claude tells the grower what it intends to check and then asks to read a humidity sensor. The recovery code glues every received fragment into one string, so after a dropped connection the saved text ends in half a sensor request.

The bug comes from treating a response as one run of prose. A Messages API message can hold several content blocks of different types: `text` for prose, `tool_use` for tool calls and `thinking` for reasoning. Recovery code has to track which block each fragment belongs to.

A `tool_use` or `thinking` block that arrived only in part is not recoverable. The place to resume from is the most recent `text` block, here the explanation to the grower, and the broken sensor call is left out. If the request used strict tools or structured outputs, the assistant discards the partial output entirely and repeats the request.